**Q: Last I heard, effort was an Opus-only thing. Can I use it with Sonnet or Haiku on the Claude API, including in Managed Agents?**

Yes. On the Claude API, effort covers five model families, and the list is identical for the Messages API and Managed Agents:

- **Claude Fable:** 5.2, 5.1 and 5
- **Claude Mythos:** 5.2, 5.1, 5 and Mythos Preview
- **Claude Opus:** 5.6, 5.5, 5, 4.8, 4.7, 4.6 and 4.5
- **Claude Sonnet:** 5.6, 5.5, 5 and 4.6
- **Claude Haiku:** 5.5

Claude Opus 4.5 is on the list but is deprecated on Anthropic-operated platforms. Other platforms, such as Amazon Bedrock and Claude Platform on AWS, have their own model lists.